# Design note: how SEP-2243 encodes unsafe header values

SEP-2243, "HTTP Header Standardization for Streamable HTTP Transport", is a Model Context Protocol (MCP) proposal created on 2026-02-04. It is Final and kept as a historical record, so the current MCP specification takes precedence wherever the two differ. The proposal mirrors selected tool arguments into `Mcp-Param-{Name}` headers so that load balancers and gateways can route MCP traffic without parsing the JSON-RPC body.

Values containing non-ASCII characters, leading or trailing whitespace, or control characters cannot travel safely as plain ASCII header text. The proposal weighed four ways of carrying them.

| Option | Mechanism | Outcome |
| - | - | - |
| Sentinel wrapping | Base64 text written as `=?base64?{value}?=` in the same `Mcp-Param-{Name}` header | Chosen |
| Separate header name | A second name such as `Mcp-ParamEncoded-{Name}` | Rejected |
| Implicit encoding | A tool annotation such as `"x-mcp-header-encoding": "base64"` | Rejected |
| Always encode | Base64 for every value | Rejected |

Sentinel wrapping won because each parameter keeps one header name, and plain ASCII values such as region names and tenant IDs stay readable and routable without decoding. Every reader has to check for the prefix, and a literal value could in theory match the pattern, but the SEP judged that risk negligible.

A separate name removes in-band ambiguity but doubles the header namespace. Intermediaries would look up two names per parameter, and a rule would be needed for requests carrying both.

Implicit encoding fails intermediaries, which would need the tool schema to tell encoded from literal values. A fixed per-parameter setting also copes badly with a parameter whose values only sometimes need encoding.

Encoding everything has the simplest rules, yet it makes ordinary ASCII unreadable and forces a Base64 decode before any inspection, which undercuts the reason for having the headers.